**Getting a branch's ID in a TypeScript agent**

A TypeScript app built on the Claude Agent SDK can split a new conversation off a saved one and learn the new conversation's ID from the init message, before any result arrives. Check for `message.type === "system" && message.subtype === "init"` and read `message.session_id`. The split itself comes from passing the saved ID as `resume` alongside `forkSession: true`.

```typescript
import { query } from "@anthropic-ai/claude-agent-sdk";

const sessionId = "..."; // the saved session

try {
  for await (const message of query({
    prompt: "Outline an OAuth2 approach",
    options: {
      resume: sessionId,
      forkSession: true,
      maxTurns: 5
    }
  })) {
    if (message.type === "system" && message.subtype === "init") {
      console.log(`Forked session: ${message.session_id}`);
    }
    if (message.type === "result" && message.subtype === "success") {
      console.log(message.result);
    }
  }
} catch (error) {
  console.error(`Session ended with an error: ${error}`);
}
```